Suppose a Go service traces most of its Claude API calls with OpenTelemetry but wants one client left out. With the Anthropic Go SDK, the service builds two clients: one receives a tracer provider, and the other has OpenTelemetry switched off at construction. The option that switches it off is `option.WithoutOpenTelemetry()`.

```go
client := anthropic.NewClient(option.WithTracerProvider(provider))
quietClient := anthropic.NewClient(option.WithoutOpenTelemetry())
```